The member gate is the third of the three connector gates in Claude Enterprise. It controls whether a member has connected their own account in the other application, which authorizes Claude to act as them. By default the gate belongs to the member, and an admin cannot connect on their behalf. A connector that has been granted remains unusable for that person until they connect, so an admin cannot guarantee that it is live for the group it was scoped to. Enterprise-managed authorization closes that gap for connectors whose providers support it.